**`gen_ai.system_instructions` in Managed Agents traces**

`gen_ai.system_instructions` is the OpenTelemetry attribute that holds the system prompt. In a Claude Managed Agents session, it is on a thread's first turn span (`anthropic.session.turn`). It needs the Full content mode, in which spans include model prompts and responses; Metadata only is the default. If your organization has a HIPAA or FERPA data-handling restriction with Anthropic, destinations export only metadata regardless of mode.